**New session and Preferred Location in the Claude Code VS Code extension**

New session, when used from a Claude editor tab in VS Code, began following the Preferred Location setting in Claude Code 2.1.275 (September 17, 2026). With Preferred Location set to Sidebar, the new session opened in the sidebar. Previously it always opened another tab. The same version changed messages sent while Claude is working: they waited at the bottom of the conversation until Claude started on them.